A marketer whose data is spread over Shopify, HubSpot, Google Analytics and ad platforms such as Microsoft Advertising (Bing Ads), LinkedIn Ads, TikTok Ads, Facebook Ads (Meta) and Google Ads can reach it from Claude through one plugin. Those platforms, along with 600+ others, make up the coverage claimed for the Funnel plugin in the Claude marketplace on claude.com.